**We paginate `skills/list`, and one skill has a huge file list. Can it continue on the next page? And do skills we leave out of the listing still have to be fetchable?**

In the MCP Skills extension (`io.modelcontextprotocol/skills`), each skill entry is atomic. Its manifest, the list of the skill's files, MUST NOT be split across pages, so a page break can fall between entries but never inside one.

Unlisted skills do have to be fetchable. Servers MUST support direct lookup independently of listing. A server MAY return an empty or partial listing, but it MUST respond to `skills/get` for every skill it serves. A host may get a URI such as `skill://code-review/SKILL.md` from a user, another skill or server instructions, and load it without listing first.